**A self-hosted session refused over a linked path**

Anders operates Claude Code self-hosted runners for his company. To save disk space he replaced the repository folder on each runner with a symbolic link to a larger volume. Following an update, sessions on those runners were refused.

Claude Code 2.1.325 (November 13, 2026) changed self-hosted runners to refuse a session whose session folder or repository path is a symbolic link. Either path being a link is enough. The release made one exception: a `checkout` hook's checkout is not refused on these grounds.

Anders inspects both paths on each runner. Where the session folder or the repository path is a symbolic link and did not come from a `checkout` hook, he replaces it with a real directory so that the runner no longer refuses the session for that reason.